A release-notes tool needs each summary as a short heading followed by three bullets. The developer used to force that layout by typing the heading's first characters as the start of the model's reply. On Claude Opus 5.6 this returns a 400 error, since that technique, a prefill, works only on Claude 4.5 and earlier models.

For an output format other than schema-following JSON, describe the layout in the system prompt, which is the Messages API request's `system` field. In Python:

```python
import anthropic

message = anthropic.Anthropic().messages.create(
    model="claude-opus-5-6",
    max_tokens=1024,
    system="Reply with one Markdown heading followed by three bullets.",
    messages=[{"role": "user", "content": "Summarize: added dark mode, fixed login, faster search."}],
)
```

The `messages` list ends with a `user` message. An instruction doesn't guarantee how the response begins, so the tool should verify the layout before publishing.